Following a client call, account executive Sofia has to add a note, set a task, update a deal and tie a new contact to the right company in HubSpot. She would rather describe the edits to Claude than make them screen by screen.

The Windsor.ai for CRM plugin in the Claude marketplace has a skill for edits, `crm-manage`, which makes confirmed changes through Windsor.ai. It works in four customer relationship management (CRM) systems: HubSpot, Salesforce, Pipedrive and GoHighLevel. The plugin as a whole covers six, but Zoho CRM and ActiveCampaign are not named for this skill. For HubSpot, its description lists creating and updating contacts, companies, deals, tasks and notes, and associating records. Sofia's note, task and deal update fall under the first part, and linking the contact to the company is an association.